For moves from Google Cloud Platform (GCP) to Amazon Web Services (AWS), the Migration to AWS plugin on claude.com does four things, according to its listing. It analyzes the user's existing GCP resources as defined in Terraform. It maps them to AWS equivalents using a re-platform strategy. It estimates costs with live AWS pricing data. Finally, it produces a detailed execution plan that includes risk mitigation and rollback strategies.